`sshHostSandboxUnavailable` set to `refuse` keeps Claude Desktop's SSH Code sessions from starting on Windows hosts. The key stops sessions wherever the sandbox from the organization's policy can't start, and Claude Code reports no sandbox on Windows. The exceptions are the cases where sessions still run under `refuse` on any host, such as a Claude Desktop configuration that asks for no sandbox.